The `client-comms/` README of the Claude for Law School Clinics plugin (`legal-clinic`, in Anthropic's anthropics/claude-for-legal repository) describes the client communication log as a "factual record of contact, not legal work product." The log is the per-case `log.md` file that tracks incoming and outgoing client contacts. The README's instruction is that the substance of those contacts goes in the log, and that strategy and analysis are kept elsewhere.